**Anatomy of a late result block**

A late result is how an async tool call on the Claude API (a slow custom tool call first answered as running) gets its output. It is a `tool_result` block in the next `user` message, and its `tool_use_id` is that of the earlier call:

```json
{
  "type": "tool_result",
  "tool_use_id": "toolu_01",
  "content": "227 passed, 1 failed: test_login"
}
```

This one is final, and a final result needs no `status`. After it, the call gets nothing more, and any output that arrives later is dropped. Every late result is tool output and is handled as untrusted, even when it repeats the job ID.